`claude-md-improver` is the skill included in the CLAUDE.md Management Plugin from Anthropic's `claude-plugins-official` repository. It audits CLAUDE.md files against the current state of the codebase, with the purpose of keeping CLAUDE.md aligned with that codebase. Codebase changes are what trigger it, and it is intended for periodic maintenance. The plugin's other tool, the `/revise-claude-md` command, belongs instead to the end of a session.